**Who actually deletes old memory files? I figured Anthropic cleans them up on its servers after a while.**

Your application does, because the files live in storage that you run. The Claude memory tool is client-side: Claude asks for a file operation under `/memories`, and your handler carries it out and returns a `tool_result` block. Retention of that data is therefore under your control. One suggested practice is to periodically remove memory files that have gone unaccessed for a long time. This client-side storage, with retention decided by the developer, is the detail given for the tool's zero data retention status. That status is eligible, with restrictions that apply to Covered Models.